An exit code of 1 from `claude import`, together with a message beginning "Could not read Claude Code config", points to a configuration file that Claude Code failed to parse. The import subcommand has to read that file for its availability check, and unlike an interactive session it has no recovery dialog to show. The file in question is `~/.claude.json`, which holds Claude Code's account details and its state for each project. Versions earlier than v2.1.222 opened an interactive session in this situation rather than exiting.